Positions on sub-processor notice, deletion, audit, liability, international transfers and standard contractual clauses (SCCs) are kept for both the processor role and the controller role in Anthropic's claude-for-legal privacy plugin. Its practice profile stores them under the DPA playbook, DPA meaning data processing agreement. For the question of who is involved, namely the data protection officer (DPO), privacy team, engineering liaison, outside counsel and escalation chain, the privacy-legal profile has a section called People.